**I'm new to Zoom's Meeting SDK on iOS and want my users to enter someone else's meeting as regular attendees. What do I do, and in what order?**

The iOS Join/Start Pattern example in the Zoom plugin for Claude (`partner-built/zoom-plugin` in the `anthropics/knowledge-work-plugins` repository) gives four ordered steps for an attendee join:

1. Request a short-lived signature from your backend.
2. Initialize and authenticate the SDK, and verify that the callback succeeded.
3. Call join with the meeting number, passcode and display name.
4. Observe meeting status and the user/video delegate events.

In this order, the join call comes only after the app has its signature and has confirmed callback success. The same example also says to register delegates before initiating meeting transitions.